When Anthropic has verified the identity of a plugin's developer, the Claude marketplace shows the developer tier Verified on the listing. One plugin with that tier, found in both the Data category and the Databases category, handles business data analysis and planning models through natural language. That plugin is Pigment.